**Q: If I pass -1 as the translation language in the Windows Zoom Meeting SDK, I just get captions in untranslated form, right?**

Yes. According to the Windows Meeting SDK captions guide in the Zoom plugin, language ID -1 means "Disable translation". Setting the translation language to -1 with `SetTranslationLanguage()` on the `IClosedCaptionController` receives closed captions without translation. Do not confuse it with 0, which is the ID for English, or 1, which is Chinese (Simplified). With `g_captionController` pointing to the meeting's caption controller, the call looks like this:

```cpp
SDKError err = g_captionController->SetTranslationLanguage(-1);
if (err != SDKERR_SUCCESS) {
    std::cerr << "Failed to set translation language: " << err << std::endl;
}
```